Finding out whether a change to Anthropic's Terraform provider handles existing configurations or state worse than before takes a side-by-side comparison of two builds. One provider is built from a baseline checkout (OLD) and another from the changed checkout (NEW). Both are hosted offline, and Terraform validates and plans identical generated workspaces against each one. Every configuration or state that fares worse under NEW gets reported. The program that does this is `tfcompat`, invoked as `tfcompat OLD NEW` and kept under `tools/tfcompat` in the anthropics/terraform-provider-anthropic repository on GitHub.